Sofia's in-house generator needs about ninety seconds to produce a Claude Code plugin from her company's schema files, and installs keep failing after a minute.

She is using a `command` plugin source, the `marketplace.json` entry type in which Claude Code runs a local tool to get the plugin directory, and she has hit its default time limit. The source takes three fields:

* `command`: a shell command that prints the plugin directory's absolute path as one line and exits 0. It must be printable ASCII, at most 500 characters, with no run of four or more spaces.
* `timeout`: a whole number of seconds from 1 to 600, defaulting to 60.
* `mode`: `copy`, the default, or `link`.

Raising `timeout` to 120 gives her generator enough room:

```json
{
  "name": "formatter",
  "source": {
    "source": "command",
    "command": "my-tool claude-plugin-path",
    "timeout": 120
  }
}
```